An operations analyst at a logistics company keeps an inventory of what each add-on to Claude can call. His spreadsheet needs the exact name of every tool that comes with the connection to the company's chat system, RingCentral Team Chat.

The RingCentral Chat plugin's listing in the Claude marketplace shows nine tools:

- `about_ringcentral_mcp_tools`
- `find_person`
- `manage_adaptive_card`
- `manage_chat_item`
- `manage_incoming_webhook`
- `manage_post`
- `manage_team`
- `read_team_chat`
- `send_post`

Five of the nine names begin with `manage_`, covering adaptive cards, chat items, incoming webhooks, posts and teams. The other four are `about_ringcentral_mcp_tools`, `find_person`, `read_team_chat` and `send_post`. He copies each name exactly as written, in lowercase with underscores. He also records that RingCentral Chat is a Beta connector, whose functionality and server features may evolve based on community and user feedback.